Imagine a tunnel proxy that already reaches an MCP server in `10.0.0.0/8`. You then allowlist just a Kubernetes Service CIDR outside RFC1918, and the first server is no longer within the allowed ranges. MCP tunnels on Claude Platform (research preview) behave this way because a custom list does not extend the default of `10.0.0.0/8`, `172.16.0.0/12`, and `192.168.0.0/16`. It replaces that default. The remedy is to write every private range your upstream servers use into `upstream.allowed_ips`.